For a ski-resort app, a Claude agent will compile lift-status reports, and the developer wants it to run in the cloud while reaching only the resort's own servers. Claude Managed Agents (beta) covers this with a cloud environment that uses limited networking. In Rust, with the `anthropic` crate and an SDK `client`, three statements create it:

```rust
use anthropic::types::beta::environments::{
    BetaCloudConfigParams, BetaLimitedNetworkParams, EnvironmentCreateParams,
};

let network = BetaLimitedNetworkParams::new(); // add the resort's hosts with .allowed_hosts([...])
let params = EnvironmentCreateParams::new("my-dev-env")
    .config(BetaCloudConfigParams::new().networking(network));
let environment_id = client.beta().environments().create(params).await?.id;
```

The hosts the agent needs are listed in `.allowed_hosts([...])` on `network`. That value goes into the cloud config, and the cloud config goes into the create params along with the environment's name. This code belongs in setup, with `environment_id` stored afterwards. Files synced with `ant apply` are the recommended way to define environments.